A Code Artifact's content is removed asynchronously when the Artifact is deleted through the Claude Compliance API, so a 200 status should not be read as confirmation that removal has finished. What the 200 confirms is that the Artifact is claimed and its deletion has been initiated. This behavior belongs to the following request, an irreversible operation covering the Artifact and all its versions:

```
DELETE /v1/compliance/apps/code/artifacts/{artifact_id}
```

Its name among the Compliance API's Apps endpoints is "Delete Code Artifact".